Evaluation files for the harness in Anthropic's mcp-builder skill, which tests MCP servers, are written in XML. The root element is `<evaluation>`. Inside it sit `<qa_pair>` elements, and each pair contains one `<question>` and one `<answer>`. This example comes from the skill's MCP Server Evaluation Guide:

```xml
<evaluation>
   <qa_pair>
      <question>Find the project created in Q2 2024 with the highest number of completed tasks. What is the project name?</question>
      <answer>Website Redesign</answer>
   </qa_pair>
</evaluation>
```